A question about the weather in Paris shows how a forced tool call is rewritten in Python. On Claude Sonnet 5, the call picked the tool with a parameter:

```python
tool_choice={"type": "tool", "name": "get_weather"}
```

Claude Sonnet 5.6 rejects that type. The prompt names the tool, the tools become strict, and `tool_choice` changes to `auto`:

```python
client.messages.create(
    model="claude-sonnet-5-6",
    max_tokens=1024,
    tools=[{**tool, "strict": True} for tool in tools],
    tool_choice={"type": "auto"},
    messages=[{"role": "user", "content": "What's the weather in Paris? Use the get_weather tool."}],
)
```

Before you ship it, limit `strict` to the tools that require it, choose an effort level, and allow space for thinking.